**Three Ways to Work on Contacts in the ActiveCampaign Plugin for Claude**

Contact data is handled by three parts of the ActiveCampaign plugin for Claude: the `/audience-health` slash command, `contact-operations` and `data-operations`. Their subject matter overlaps, but the plugin's marketplace listing gives each a different job.

| Part | What it does | What it covers |
|---|---|---|
| `/audience-health` | Analyzes and recommends | Contact list health, engagement levels, data quality |
| `contact-operations` | Manages | Contacts, lists, tags, segments, custom fields |
| `data-operations` | Performs bulk operations | Mass tagging, list migration, field cleanup, data import |

`/audience-health` is the analytical one. It looks at the health of a contact list, how engaged the contacts are and how good the data is, and it gives cleanup recommendations.

`contact-operations` has the widest scope of the three. It is intended for a user who wants to organize contacts, run bulk operations, clean up data or understand segmentation strategy, which is the approach to dividing contacts into segments.

`data-operations` concentrates on bulk work, where one operation touches many contacts. The listing attaches two safeguards to it: before executing, it always shows a preview of the changes, and it warns about automation triggers.

Bulk work and cleanup appear in the descriptions of both `contact-operations` and `data-operations`. The statement about previews and trigger warnings appears in the description of `data-operations`.